**Loops in Claude Code's `/usage` breakdown**

Loops is a part of the `/usage` plan breakdown that requires Claude Code v2.1.242 or later and a Pro, Max, Ultra, Team, or Enterprise plan. It lists the heaviest `/loop` tasks and other session-scoped scheduled tasks that ran recently in terminal sessions, one row each, ordered by total tokens, and gives a count of the remaining tasks. Each row states how often the task fires, how many times it ran, its total tokens, its tokens per run, and when it last ran.